**Workload identity federation isn't available to me, and I can't use the `ant` CLI. I believe the Anthropic Terraform provider still accepts an API key. Correct?**

Correct, and the kind of key matters. If you can use neither a workload identity federation profile nor an `ant` CLI login, the Anthropic Terraform provider's README says to set the environment variable `ANTHROPIC_API_KEY` to an Admin API key. The README offers this as the fallback, after the federation profile for pipelines and `ant auth login` for terminals. With the variable set, run `terraform init` and `terraform apply`. Should you move to a profile later, unset `ANTHROPIC_API_KEY`, because the provider uses it first.